**Why did Claude refuse to save the installer my MCP App generated?**

*My MCP App builds a small installer and sends it with `app.downloadFile`. CSV exports work fine, but this one goes nowhere. Is my data broken?*

The file name is the thing to check. An MCP App is an interactive UI that an MCP server renders in Claude, and `app.downloadFile` is how it saves a file to the user's device. Claude keeps a blocked list of file extensions, and it refuses any file whose name ends in one of them. That list includes programs, installers, shortcuts, and some script types. The saved name comes from the last path segment of the item's `uri`, so look at the extension there. A refused file produces no dialog, and the result has `isError: true`.